A managing partner at a small firm is budgeting for legal automation and asks what comes ready in the free templates and whether he could cut lawyer review time to zero.

The managed-agent cookbooks in Anthropic's anthropics/claude-for-legal repository provide a working manifest structure, a reference architecture with security tiers, skills proven in the Claude Code plugins, and steering-event examples. They do not provide a production-ready agent. His team must wire the MCP connectors to its own systems, set the cadence, configure notification routing, tune the prompts for its practice, and run its own evaluation before trusting the output. On his second question, the cookbooks are explicit that they are not a replacement for a lawyer: "These agents monitor, extract, and draft. A lawyer reviews, verifies, decides." His budget has to cover both setup work and attorney review.